**How do I get Claude Code to use my own ripgrep install?**

Set `USE_BUILTIN_RIPGREP` to `0`. Claude Code comes with its own copy of `rg`, the ripgrep executable, and this value tells it to use the system-installed `rg` instead.

For the current terminal session on macOS, Linux, or WSL:

```bash
export USE_BUILTIN_RIPGREP=0
claude
```

In Windows PowerShell, run `$env:USE_BUILTIN_RIPGREP = "0"` before `claude`. To make the choice apply every time `claude` runs, however it's launched, add it to `~/.claude/settings.json`:

```json
{
  "env": {
    "USE_BUILTIN_RIPGREP": "0"
  }
}
```